**When I pass `instructions` to `compaction`, they get appended to the built-in summarization prompt, correct?**

No, they replace it. In the beta Messages API (`POST /v1/messages`), the `compaction` parameter summarizes the conversation in `messages`, and its optional `instructions` string takes the place of the server's default summarization prompt for that request. Write it as a full prompt rather than as an addendum.

```json
{
  "compaction": {
    "type": "summarize",
    "instructions": "Summarize this conversation, keeping decisions made and open tasks."
  }
}
```

The string can be at most 16384 characters long. An empty or whitespace-only value counts as absent, so sending `""` does not blank out the default prompt. The replacement holds for that request only.